**Getting an SDK client inside a test of anthropic-sdk-python**

When a test in anthropic-sdk-python needs a client, the default is to take a shared one instead of constructing it. The CLAUDE.md contributor guide reserves hand-built clients for tests that require specific client arguments. Every other test relies on fixtures that are already aimed at `TEST_API_BASE_URL` and that take a parameter for strict validation. These fixtures live in `tests/conftest.py`, and their names are `client` and `async_client`.